Piloting on a single module or a single unit, before touching the whole estate, is the recommended way to begin, because certain steps launch many agents at the same time and usage on a large system is real. This guidance comes from the README of Anthropic's Code Modernization plugin. Claude Code is a prerequisite, and once it is available the plugin is added by typing `/plugin install code-modernization@claude-plugins-official`.